**Q: I'm new to the Anthropic Terraform provider. Am I right that the `anthropic_beta_memory_stores` data source works with an empty block, with nothing required?**

Yes. The data source, which lists memory stores, has no required arguments, so this block is complete:

```hcl
data "anthropic_beta_memory_stores" "all" {}
```

It accepts five optional arguments. `betas` adds values to the `anthropic-beta` header. `created_at_gte` and `created_at_lte` restrict the results to stores created at or after, or at or before, a given time. `include_archived` brings archived stores into the results, which leave them out by default. `max_items` sets the maximum number of items to fetch, and all items are fetched when it is unset or 0. The provider is in public beta, so breaking changes may occur as development continues.